Whether a Claude Files API request needs a beta header comes down to one filter. The API has left beta, so its requests generally go out without one. When a developer lists only the files of a particular Claude Managed Agents session, the listing is filtered by that session's ID, and Managed Agents is still in beta. That filtered form, `files.list` with `scope_id`, must be sent with `managed-agents-2026-04-01`.